A TypeScript client for Claude Managed Agents has to process each event, keep reading while the agent waits for its input, and exit on any other idle or on termination. Given `stream`, opened with `client.beta.sessions.events.stream(session.id)`, and an application-defined `handle`, this loop does all three:

```ts
for await (const event of stream) {
  handle(event)
  if (event.type === 'session.status_terminated') break
  if (event.type === 'session.status_idle') {
    if (event.stop_reason.type === 'requires_action') continue // waiting on the client
    break // end_turn, retries_exhausted, or budget_reached
  }
}
```

The pattern is the idle-break gate. Its `continue` branch needs one safeguard on self-hosted sandboxes, where an idle with nothing to answer means that the worker failed.